Diego, a school administrator, tried his attendance-summary Agent Skill on tidy exports and got good summaries each time. Then a teacher sent a file with a broken header row, and Diego realized he had never tried anything messy.

An Agent Skills eval set, meaning the collection of test cases kept in `evals/evals.json` inside the skill directory, should include at least one edge-case prompt that tests a boundary condition. Three kinds qualify: a malformed input, an unusual request, or a case where the skill's instructions might be ambiguous.

The teacher's broken export suits the first kind. Diego can write a realistic prompt for it, describe in `expected_output` what a successful response looks like, and list the export under `files`. He could also reread `SKILL.md`, find an instruction with two possible readings, and write a prompt aimed at it.